The Integrated Apps page of the Microsoft 365 Admin Center, at `https://admin.cloud.microsoft/?#/Settings/IntegratedApps`, is where an admin deploys the customized Claude Office add-in manifest produced by the claude-for-msft-365-install plugin. The admin chooses **Upload custom apps**, sets App type to **Office Add-in**, picks **Upload manifest file (.xml) from device** and selects `manifest.xml`. Next comes the Users screen, where the add-in is assigned to people. The deployment ends with **Accept permissions** followed by **Finish deployment**.